Music schools use a practice-plan generator whose traffic goes partly to Claude Platform on AWS and partly to Claude Models on Google Cloud (Anthropic managed). Today the developer matches requests to schools by comparing timestamps in two log files, and she wonders whether each cloud needs its own tagging code.

User profiles replace the log matching, since a request that carries a profile's ID is attributed to that end customer. Both platforms expect the ID in the same place:

```
anthropic-user-profile-id: uprof_011CZkZCu8hGbp5mYRQgUmz9
```

With an SDK she doesn't write the header by hand, because the SDK's user profile argument sets it. On each of the two platforms, profiles are created in her organization on that platform, with no link needed in that case. Amazon Bedrock is different from Claude Platform on AWS: it doesn't read this header and takes the ID in the request body.